A director dislikes discovering, after a deck is finished, that the content or the colors are not what he pictured. The fsi-strip-profile skill in the investment-banking plugin of Anthropic's anthropics/financial-services repository includes a checkpoint before any slide of a strip profile (a pitch-book company profile) is built. It tells Claude to print an outline to chat with 4-5 bullet points per item, using actual numbers and no placeholders. Claude is also told to print its style choices: fonts, colors as hex codes, and the chart type for each data set. Finally it asks for alignment with the question "Does this outline and visual strategy align with your vision?" The director can therefore correct a figure or swap a chart type while the plan is still text in the chat.